**An old tutorial fills the prompt cache by asking Claude for one token. Should I follow it?**

That tutorial shows the earlier workaround, `max_tokens: 1`. The Claude API replacement is `max_tokens: 0`, which writes the cache at your `cache_control` breakpoint and returns immediately with `content: []`, `stop_reason: "max_tokens"` and a populated `usage` block.

The zero-token form improves three things: there is no single-token reply to throw away, no output tokens are billed, and anyone reading the call can tell that it exists only to warm the cache. The normal cache-write charge on `cache_creation_input_tokens` still applies. Before switching, check the request against the combinations that `max_tokens: 0` rejects: `stream: true`, `thinking.type: "enabled"`, `output_config.format`, `tool_choice` of `{"type":"tool"}` or `{"type":"any"}`, and Message Batches.